**Q: I assumed a FileChanged hook in Claude Code could veto edits to a file. I return `continue` in the JSON and nothing is stopped. What am I doing wrong?**

The hook is working as designed, because the FileChanged event has no decision control. It runs when a watched file changes on disk, and it cannot block that change from occurring. From the JSON your hook outputs, Claude Code reads `watchPaths`, which replaces the dynamic list of watched files, and `systemMessage`, which appears as a brief terminal notification in interactive sessions. The `continue` field is discarded, which explains what you saw. Use FileChanged to react to a change, for example by reloading environment variables after a project configuration file is modified.